**Fields of `SDKTaskNotificationMessage`**

`SDKTaskNotificationMessage`, the TypeScript Agent SDK's notice that a background task ended, always includes `task_id`, `status`, `output_file`, `summary`, `uuid` and `session_id`. Fields marked `?` below are optional, and some need newer releases: `resource_links` needs Agent SDK v0.3.257, `reason` v0.3.273, and the top-level `duration_ms` v0.3.334, or later.

```typescript
type SDKTaskNotificationMessage = {
  type: "system";
  subtype: "task_notification";
  task_id: string;
  run_id?: string;
  tool_use_id?: string;
  status: "completed" | "failed" | "stopped";
  reason?: "worker_restart" | "unfinished_at_resume";
  task_type?: string;
  output_file: string;
  summary: string;
  ambient?: boolean;
  usage?: {
    total_tokens: number;
    tool_uses: number;
    duration_ms: number;
  };
  duration_ms?: number;
  resource_links?: SDKMcpResourceLink[];
  uuid: UUID;
  session_id: string;
};
```